**Q: Total beginner here. I'm staring at the blank `description` line in my first Agent Skill, which fills in PDF forms. What goes there?**

Write two things: what the Skill does and when to use it. Be specific, and include the key terms for the task, which in your case means words such as PDF, form and fields.

```yaml
description: Fills PDF form fields with values from a spreadsheet. Use when the user needs a PDF form completed or its fields updated.
```

The first sentence gives the function and the second gives the occasion. This matters because only each Skill's name and description are loaded at startup, and Claude reads the rest of `SKILL.md` when the Skill becomes relevant. Stay within 1,024 characters and leave out XML tags.